**Q: For `forceLoginOrgUUID` in Claude Desktop, I just reuse our `deploymentOrganizationUuid`, correct?**

No, those are different values. `deploymentOrganizationUuid` is a UUID that you generate yourself. `forceLoginOrgUUID`, the managed-profile key that limits standard Claude Desktop sign-in to your organization, takes your Claude organization's ID.

To get the right value, go to **Organization settings > Desktop 3P > Connection**. Under **Desktop sign-in**, find the **Allow only this organization with device management (MDM)** row and copy both the **Key** and the **Value** from it. Then add them to the managed profile on devices running Claude Desktop 2.37337.0 or later; earlier versions ignore the Enterprise Admin Console when the key is set.